Before each customer call, a newly hired account manager spends half an hour digging through email, recordings and chat history. His manager wants every rep to prepare like the strongest ones do.

The Claude Cowork sales plugin used at Anthropic encodes how that team's best sellers work as five skills:

- a morning briefing that organizes the day;
- call prep that pulls the full account context into one brief;
- post-call follow-up that drafts the email and updates the opportunity;
- competitive intelligence that tracks what is moving in the market;
- asset creation that generates custom collateral on demand.

Anthropic says the morning briefing organizes the day in about two minutes, covering today's calls, which deals need attention and what changed overnight. It also says that call prep, which took thirty minutes of manual research, now happens in the background during the previous call.